For `token_lifetime_seconds`, Workload Identity Federation on Claude Platform accepts integers from `60` through `86400`. The unit is seconds, so the permitted span runs from 1 minute to 24 hours, and the default is `3600`. Anthropic checks the range at request time and rejects anything outside it. A setting of `900` (15 minutes) or `43200` (12 hours) is valid, while `45` is too short and `90000` is too long.